**The `wslInheritsWindowsSettings` key**

`wslInheritsWindowsSettings` is a Claude Code key that, when set to `true`, makes Claude Code running in WSL2 read a managed policy deployed on Windows. It matters for a Bash sandboxing policy, because on Windows computers sandboxing runs only in WSL2. Administrators set the key in one of two places: the HKLM registry or the Windows managed settings file.